A management consultant juggles three clients and keeps a text file of background paragraphs: how he likes reports written, what each engagement covers, and who the stakeholders are. He pastes the relevant paragraphs at the top of every request to Claude, and when he forgets one, the result misses the mark.

What he is rebuilding by hand is standing context, meaning background that stays in place so it need not be restated for each task. Claude Cowork, in which Claude works directly with files, folders, and apps, is given standing context in two ways: global instructions and projects. The consultant could move his general writing preferences into global instructions and put each client's background into a project. The "Make Claude Cowork yours" part of the Claude Academy course "Introduction to Claude Cowork" covers both global instructions and projects.